**The `.mobileconfig` and `.reg` exports**

The `.mobileconfig` profile and the `.reg` policy file are two options in the **Export** menu of Claude Desktop's in-app configuration window for third-party inference. Both are deployment artifacts for a fleet managed by MDM (mobile device management). The `.mobileconfig` profile is for Jamf or any macOS MDM. The `.reg` policy file is for Intune, Group Policy, or any Windows MDM.